Imagine an agent that wants Claude API documentation and finds one search tool in its session, supplied by an MCP server for some other product. The tool happens to be called `search_docs`. Treating it as the Claude Platform documentation tool would be a mistake, since tool names can repeat across servers. Ownership is settled by reading the server name. Only when that name includes `claude-platform` is the tool one of the Claude Platform docs MCP server's tools.